**Questions and Answers on Contact Manager for GoHighLevel**

*What is this plugin for?*
Contact Manager for GoHighLevel is a Claude marketplace plugin by MakeBox AI that helps keep GoHighLevel contacts clean and easy to use from the chat.

*What jobs does that cover?*
A user can find people and segments, open one full contact card, and spot duplicates and empty fields. The plugin also adds new contacts and changes tags or fields for many people.

*Someone has a business card and wants that person saved in GoHighLevel. What handles it?*
That job belongs to the skill named add-contacts. A business card is one of its example inputs, along with an email or notes.

*How many contacts is add-contacts meant for?*
It adds either one new GoHighLevel contact or a small pasted list.

*What if the person is already in GoHighLevel?*
The add-contacts skill checks for people who already exist, and it adds contacts after that check.

*Does each MakeBox plugin for GoHighLevel need its own plan?*
According to the plugin's listing, no. MakeBox AI writes: "One MakeBox plan covers all the tools and all MakeBox plugins for GoHighLevel." By that statement, the same plan applies to this contact plugin, to the other MakeBox plugins for GoHighLevel and to the full set of MakeBox tools.